`tool_use_limit_reached_error` and `compaction_limit_reached_error` are session error types that the Anthropic Python SDK (anthropic-sdk-python) added in version 2.4.0, released on 2026-11-02. The first names a reached tool use limit and the second a reached compaction limit. Both types were introduced in the same release.